**Federated login and workspace targeting in the `ant` CLI**

*Question:* As far as I remember, `ant` has no OAuth or federation support. Is that still right? I also need the OIDC exchange to go to one particular workspace.

*Answer:* That has been out of date since May 2026. Version 1.5.0 of Anthropic's `ant` CLI (anthropics/anthropic-cli), released on 2026-05-04, added three authentication features: Workload Identity Federation, interactive OAuth and auth profiles. Workspace targeting came one day later. Version 1.6.0, released on 2026-05-05, allowed targeting a workspace for the OIDC (OpenID Connect) federation token exchange. So 1.5.0 introduced federation itself, but for your case, where the token exchange must point at a specific workspace, 1.6.0 is the release that added it.